An engineer at a hotel chain joined Anthropic's early trial of linking Claude to a private booking system. He assumes that being in the trial already entitles his company to the current version, and he schedules the move for Friday.

That assumption is wrong for MCP tunnels in Claude Enterprise. Research preview access doesn't carry over, so the organization needs access to MCP tunnels separately.

He can find out where he stands by opening the research preview tunnel's page in **Organization settings > Tunnels** in claude.ai. If the organization has access, that page shows a **Beta** badge or a **Beta token**. If it shows neither, he asks the company's Anthropic account team for access to MCP tunnels, and then checks the page again. His existing research preview tunnel keeps working while he waits.